A freelance consultant helps local businesses rank higher in search results. He pays for one keyword research subscription and does not want to buy a second just to use a plugin.

The marketing plugin in Anthropic's GitHub repository anthropics/knowledge-work-plugins has an SEO connector category with the placeholder `~~SEO`, which plugin files use for whatever SEO tool the user connects. It includes two servers, Ahrefs and Similarweb, and lists Semrush and Moz as other options. The included ones are MCP servers, connectors to outside tools, that the plugin's `.mcp.json` file pre-configures, but any MCP server in the category works. If his subscription is Ahrefs or Similarweb, the server comes with the plugin. If it is Semrush or Moz, he can connect an MCP server for it in the same category. The plugin also offers a `/seo-audit` command for keyword research, on-page analysis, content gaps, technical checks and competitor comparison.